The weekly chart of blocked Claude requests at a catering company shows a flat stretch on Thursday afternoon. The developer who built it from the Activity Feed first read the gap as an unusually well-behaved few hours.

It may have been an outage. The company runs Inference hooks (Claude Enterprise only), and sustained failures of its AI security server trip a circuit breaker that stops enforcement. During a tripped period, no per-request Inference hooks activities are recorded, so denials such as `inference_hooks_request_denied` vanish from the feed. What remains is one `inference_hooks_circuit_breaker_tripped` activity for each trip, and it is the feed's only record of that window.

The chart should read that activity type too and mark each occurrence, so that an empty stretch following a trip is labeled as unchecked time instead of zero denials.